Automatic pause is the risk detection setting in self-hosted Claude Managed Agents for stopping an agent that keeps taking risky actions. Once it is on, the server pauses an agent when a check finds three or more high-risk sessions in 24 hours. A pause stops the agent's running sessions, so read the findings for your agents first and see what risk detection flags before you enable it.